**Where an "Applied balance" comes from**

An "Applied balance" line on a Claude API invoice records an existing account balance applied automatically, and it has two possible origins. The first is a previous invoice that totaled less than $0.50, the minimum amount the billing system can charge, and so rolled into the current invoice. The second is a credit the account was carrying, for example from a credit note or an overpayment.